**Reconnect and sign-in messages on an MCP task**

Four status messages on a Claude Code MCP task, a long-running job on a Model Context Protocol server, are resolved from the `/mcp` command. `reconnecting…` calls for a manual reconnect if it remains, and `server '<name>' did not reconnect within 300s` calls for one as well. `needs a sign-in to <server>` and `server '<name>' asked for a sign-in, and none was accepted within 300s` both mean you should sign in from `/mcp`. While any of them shows in `/tasks`, the job may still be running.